A pull request for a climbing gym's membership agent replaces the credential-encryption key and lists the old key in `compose.config.yaml` so that earlier data stays readable. Keeping the old key is right, but the location would stop the server.

On a self-hosted Claude Managed Agents server with PostgreSQL, `store.credentials_encryption_keys_retiring` holds earlier keys that the server can still decrypt with during a key rotation. It is environment only, so the server doesn't start if it is in the settings file. It also needs `store.credentials_encryption_key`, the current key.

The old key goes in `CMA_STORE__CREDENTIALS_ENCRYPTION_KEYS_RETIRING`. In the Docker Compose stack, add that name to the `environment:` list of the `cma-server` service, set its value in `.env`, and run `docker compose up -d`, because a restart doesn't reread `.env`. An upgrade replaces `docker-compose.yml`, so repeat the edit in the new release's file.